Five tools, named for searching, extracting, crawling, mapping, and researching, come with one of the web-access connectors for Claude. Their exact identifiers are `tavily_search`, `tavily_extract`, `tavily_crawl`, `tavily_map`, and `tavily_research`. All of them belong to Tavily, the connector whose Claude marketplace page at claude.com/marketplace/plugins/tavily-connector lists them under the heading "Tools."